**Can I isolate what Claude Code touches on disk and on the network? Does that mean running in the cloud?**

No cloud is involved. Run `/sandbox` to opt into Claude Code's open-source sandbox runtime, which runs on your own machine. It supports both file isolation and network isolation, and it improves safety while reducing permission prompts. You choose among three modes:

- Sandbox BashTool, with auto-allow
- Sandbox BashTool, with regular permissions
- No sandbox

Sandboxing is off by default, and your organization's policy may disable it. If the command returns "not available," your admin has likely not enabled it for your workspace.